# Migration note: retiring a self-hosted code runner

A team has an internal service that takes code written by Claude, runs it on the team's own machines and posts the output back. Moving to the code execution tool on the Claude API removes most of that loop and changes three assumptions.

**The switch itself.** One entry in `tools` replaces the custom tool definition (Python SDK):

```python
import anthropic

client = anthropic.Anthropic()

response = client.messages.create(
    model="claude-opus-5-6",
    max_tokens=4096,
    messages=[{"role": "user", "content": "Compute the first 200 prime numbers and their sum."}],
    tools=[{"type": "code_execution_20250825", "name": "code_execution"}],
)
```

**Who runs the code.** The API executes each command server-side and hands the output to Claude inside the same request. The handler that ran code and built `tool_result` blocks for it can be deleted. Keep the handler for client tools, meaning the tools that your application executes. If Claude calls one of them alongside code execution, the response contains the code execution call with no result yet. That result shows up in a later response, once you have returned `tool_result` blocks for the client tools.

**What the code can reach.** Everything runs in a secure, sandboxed container that is cut off from the internet. If the old runner installed dependencies on demand, that step has no equivalent: packages can't be downloaded at runtime, and the pre-installed libraries are the complete set.

**What carries over between calls.** A long-lived worker kept its working directory from job to job. The code execution tool starts every request in a new container, unless the request passes back the container ID from an earlier response.